An immunologist at a biotech firm has several hundred unread papers bearing on one question and no week free to read them. Anthropic's "Enterprise AI Transformation Guide for Life Sciences" describes this problem directly, saying that scientific knowledge doubles every few years and that staying current across hundreds of papers by hand is impossible. It recommends research synthesis and literature review as a first pilot project. According to the guide, Claude synthesizes findings across large bodies of literature, drawing on PubMed, bioRxiv and proprietary databases, and delivers cited, structured insights tied to a specific research question. The immunologist would frame his question and then check the cited output himself. The guide says risk stays low because the work remains assistive and fully reviewable.